**Going back to ordinary tool calls in Claude Code**

When one location says `1` and another says `0`, Claude Code's experimental Code Mode stays off. That makes a single `0` enough to stop Claude from making tool calls through JavaScript. It can go in your shell, a `--settings` file, or `~/.claude/settings.json`:

```json
{
  "env": {
    "CLAUDE_CODE_EXPERIMENTAL_CODE_MODE": "0"
  }
}
```

The alternative is to clear the setting everywhere. Take `CLAUDE_CODE_EXPERIMENTAL_CODE_MODE` out of all three kinds of location and begin a new session.